During design review for a dairy's delivery-route agent, the architecture sketch shows every database arrow passing through a transaction-mode connection pooler. A reviewer asks whether the self-hosted Claude Managed Agents server can really work that way.

Two arrows have to be redrawn, because a pooler in transaction mode can't carry these PostgreSQL connections:

- the one connection on which the server listens for notifications, set by `store.listen_database_url` (`CMA_STORE__LISTEN_DATABASE_URL`)
- the connection that the server's `migrate` command uses, set by `store.migrate_database_url` (`CMA_STORE__MIGRATE_DATABASE_URL`)

Both settings take the value of `store.database_url` when left unset. If that main string names the pooler, the listener and the migration inherit it without anyone choosing so. The developer should give each of the two settings a connection string that avoids the transaction-mode pooler. They apply only with `store.backend: postgres`.